Working through the Claude Cookbook notebooks in Python, a freelance developer named Olu begins writing his own loop to dig generated spreadsheets out of Claude's reply and save them under recognizable names.

The cookbook's tutorial "Introduction to Claude Skills" (October 14, 2025) already includes helpers for files made by beta Claude Skills such as `xlsx`. They come from `file_utils`, a local module belonging to the cookbook, so Olu needs that module on his import path.

```python
from file_utils import download_all_files, extract_file_ids, print_download_summary

file_ids = extract_file_ids(excel_response)
if file_ids:
    results = download_all_files(
        client, excel_response, output_dir=str(OUTPUT_DIR), prefix="budget_"
    )
    print_download_summary(results)
```

Here `excel_response` is the result of `client.beta.messages.create`, and `OUTPUT_DIR` is the destination folder. `extract_file_ids` gives back the file IDs, `download_all_files` saves each file with the prefix at the start of its name (`outputs/budget_*.xlsx` in the tutorial), and `print_download_summary` reports on the downloads.